An event agency has wrapped up a conference, and the project manager, Hana, wants the Claude Tag Bundle taken off the event's Slack channel. She removes it, then accidentally runs the same command twice and sees an error the second time.

The operation is Detach Bundle in the Claude platform's beta organization API. It detaches a Claude Tag Bundle from a Slack channel or a Slack workspace:

```
DELETE /v1/organizations/claude_tag/bundles/{bundle_id}/targets/{target_id}
```

Here `bundle_id` names the Bundle and `target_id` names the Bundle Target, the object representing that one attachment. A repeated detach returns 404, which explains what Hana saw: her first call had already removed the attachment. After the detach, a Get Bundle Target request on the same path also returns 404.